**I built a host that watches non-interactive Claude Code sessions, and I want "idle" whenever a turn finishes, background agents or not. Possible?**

Set `CLAUDE_CODE_BG_TASKS_REPORT_RUNNING` to `0`. The non-interactive session then reports an idle status to its host at every turn end, even while background work is still running.

```bash
export CLAUDE_CODE_BG_TASKS_REPORT_RUNNING=0
```

The `0` opt-out needs Claude Code v2.1.269 or later. From that version on, the default is to keep reporting a running status past turn end while a background agent, workflow run or similar work is live. With the opt-out, your host may announce that Claude is waiting for input while that work is still in progress.